**Does the Delegating to Agents plugin fit the job? A decision guide**

Four questions help in judging whether Delegating to Agents, a plugin listed in the Claude marketplace, matches a given need.

**Is the work bounded?** The plugin's listing describes its purpose as handing "bounded work" to another AI agent. A task with a clear scope matches that description.

**Which agent should receive it?** The recipient is another AI agent's CLI or TUI, that is, a command-line interface or a terminal user interface. Codex, Cursor, Pi, Claude Code and Hermes are the agents that the listing names, so a plan to pass work to any of those five is within the stated purpose.

**What should the handoff include?** One skill, `delegating-to-agents`, comes with the plugin, and nothing else appears among its included items. The listing says that the skill sends the work out with a complete brief and an isolated workspace, provides progress updates that can be watched, and has results reported back up the chain. Someone who wants to hand a defined task to Codex, follow its progress and get the outcome reported back is asking for what the skill describes.

**Where did it come from?** For anyone who checks origins before adding a plugin, the listing gives a credit: `davidondrej/skills` (MIT) is the original, and Lex from SigmaStudioz is the person who adapted it into Delegating to Agents.